# Design note: an unattended translation worker in Rust

**Context.** A background worker sends long manuals to the Claude API through the Rust SDK and saves each finished translation. Nobody watches the output while it is produced.

**Decision 1: the output limit is 64,000 tokens.** The limit is set on the request params with `params.max_tokens(64000)`, which leaves room for a long manual.

**Decision 2: the worker streams, although it shows nothing live.** The reason is the size of the limit. When `max_tokens` is above 21,333 and the client has the default timeout, the non-streaming `create()` fails before the request is sent. The worker keeps the default timeout and asks for 64,000, so it uses `create_stream()`.

**Decision 3: there is no event loop.** Only the whole translation matters here. The SDK allows a caller to skip reading events and go straight to `final_message()`. For the stream to build that message, `accumulate()` is called before `.await`:

```rust
let params = params.max_tokens(64000);
let mut stream = client.messages().create_stream(params).accumulate().await?;
let message = stream.final_message().await?;
```

Three lines therefore give the worker a complete message, with the streaming handled inside the SDK.

**Consequence: recovery belongs to the worker.** The Rust SDK does not retry a stream once it has started. If a translation fails partway through, the SDK makes no second attempt, so the worker has to treat that manual as unfinished and decide for itself whether to send the request again.

**Rejected alternative.** Lowering `max_tokens` to 21,333 or less would take the request out of the range where `create()` fails under the default timeout, but it would cap each translation at about a third of the chosen limit.